# Checking that traced conversations are complete before using them

Spans pulled from Claude OpenTelemetry traces for an eval set may not hold the whole exchange. Full content mode allows 0.75 MB of content per span by default, and the SDK or the API trims whatever exceeds the limit. Trimming starts at the front for request spans, taking the system prompt and oldest messages, and at the tail for tool spans, taking the result's final blocks. You can identify the shortened spans because they have `anthropic.content.truncated` set to `true`.